**Q: Someone edited our org-wide Claude instructions. Can I pull the old and new wording from the Compliance API? The entry just says true and true, which looks like nothing changed.**

You can't get the wording from this entry. The `organization_instructions` update, in the `updates` array of a `ClaudeOrganizationSettingsUpdated` activity from `GET /v1/compliance/activities`, shows only whether instructions were saved and never includes their text. Organization instructions are the standing instructions for Claude that apply to every member.

True and true does signal a real change. Each boolean says whether instructions existed, so read `previous_value` first and `current_value` second:

- False then true: instructions were added.
- True then true: their text was edited.
- True then false: they were cleared.

Your entry is the edit case.